**The `email_verified` claim in sign-in with Claude**

`email_verified` is an ID token claim about the address in the `email` claim. In signing in with Claude, a beta service on Claude Platform, it needs the `email` scope. The claim has two states only: it is `true`, or it is absent. It is never `false`. When an ID token from a sign-in lacks the claim, the app should treat the address as unverified.